An environment in Claude Managed Agents (beta) is created from a `name` and a `config`. This Python call defines a cloud environment with limited networking and package managers allowed:

```python
environment = client.beta.environments.create(
    name="weather-env",
    config={
        "type": "cloud",
        "networking": {"type": "limited", "allow_package_managers": True},
    },
)
```

The returned object has an `id`, which you pass as `environment_id=environment.id` to `client.beta.sessions.create(...)`.